**`The response above may be incomplete` after a stall in Claude Code**

`The response above may be incomplete` is the notice Claude Code shows when it aborts a stalled connection partway through a response. Partway means that Claude has completed a block of text or a tool call, or started one after finishing its thinking, but hasn't finished the response. Claude Code keeps what Claude completed and continues the turn from any finished tool calls. In a non-interactive session, and for a subagent's response in any session, Claude Code may first prompt Claude to continue the response.